A platform team moved Claude Code cloud sessions onto its own servers so that everything Claude does would start from inside the company network. Tomás, who maintains the container image, learns that Claude's issue-tracker lookups still take an outside route, and he wants them brought in.

The team runs a Claude Code self-hosted environment, which is in public beta on Team and Enterprise plans and executes sessions on runners that the team deploys. The lookups use a claude.ai connector, such as GitHub, Slack, or Linear. Anthropic calls those connectors from its own infrastructure, and the traffic passes through `api.anthropic.com`.

The fix for Tomás is to replace the connector with an equivalent tool running as a local MCP server on the runner image. To stop self-hosted sessions from using the claude.ai connector, he can also filter it out with the `allowedMcpServers` and `deniedMcpServers` policy settings.